**Decision guide: how people join an Enterprise Admin Console organization**

The Enterprise Admin Console manages Claude Desktop 3P settings for the members of a Claude Enterprise organization. Three decisions determine who those members are.

**Will you use single sign-on?** It is the recommended choice, and the time to set it up is before any invitations go out. A deployment still works without it. In that case an invited user signs in with a work email address.

**How large is the rollout?**

| Situation | Choice | Result |
|---|---|---|
| Pilot | Keep the default **Invite only** setting | Only people you invite can join |
| Wider rollout | JIT or SCIM provisioning | People join at their first sign-in, or are synced from your directory |

**Do you want Member invites?** An organization without single sign-on can also turn on **Member invites**, found under **Organization settings > Organization and access**.

That option carries a warning for any organization that restricts users with permission policies. In such an organization, don't set **New member approval** to **Approve automatically**. With automatic approval, a restricted user can leave the Claude organization, join it again in no group, and receive the organization-wide settings in place of the restricted ones.

As an example, a team trying Claude Desktop 3P with a handful of colleagues changes nothing and stays on **Invite only**. A company that later opens the deployment to all staff moves to JIT or SCIM provisioning.